**Will a new system instruction break my Claude prompt cache?**

*I've been burned before: I added one sentence to the system prompt and a long session got reprocessed. Does adding a `role: "system"` message to `messages` do the same thing?*

It doesn't. Your earlier miss happened because the top-level `system` field is near the start of the hashed prefix, and a cache hit needs a byte-for-byte match. A mid-conversation system message is appended at the end of the history, so the turns already in cache remain byte-identical. The request that introduces the instruction reads those turns from cache and processes only the new material as fresh input.

This assumes caching is enabled with `cache_control` in your Messages API requests, and that the model supports mid-conversation system messages, as Claude Opus 5.6 does.